With time for only one fix this sprint, the developer of a car-repair manual assistant has two bugs in which the prompt shifts between turns. Which goes first?

Cache diagnostics on the Claude Messages API helps rank them. On a turn sent with a real `previous_message_id`, a `cache_miss_reason` whose `type` is `model_changed`, `system_changed`, `tools_changed` or `messages_changed` means the request changed. `usage.cache_read_input_tokens` then shows how much that matters.

The first bug returns `tools_changed` with zero cache reads. For low or zero reads, fix the cause that `type` names, which here means sending the same tools in a fixed order every turn. The second returns `messages_changed` with high reads. This rare pairing means the change came late in the prompt and an earlier `cache_control` breakpoint still hit. It is worth fixing but low impact, so it can wait.